**I've written five or six Claude Code plugins for our platform team, and I keep tweaking them. What's the sensible way to get them to everyone and make sure people pick up my changes?**

Create your own plugin marketplace. In Claude Code, a marketplace is a directory or repository with a `.claude-plugin/marketplace.json` file cataloging your plugins, and it's built for your situation: a group that you pick, such as one team or a whole organization, installs your plugins and goes on getting your updates from a catalog under your control.

Two needs point to it: a chosen audience and ongoing updates. If you only wanted to hand one plugin to a few people, sending its directory or a `.zip` would do, and reaching everyone means submitting to Anthropic's directory.